On a Monday morning, Kwame, who looks after integrations for a project-management team, learns that a vendor has changed one of its endpoints. He also has a small fix to a helper script waiting. He wants to know which files to touch and what to check before submitting.

The contributing guide of anthropics/claude-tag-plugins, the repository of @claude plugins for SaaS services, covers modifications to an existing plugin. For an API endpoint change, a contributor updates both `SKILL.md`, the plugin's connection guide, and the relevant `references/*.md` file. The `SKILL.md` edit applies only if the operation is documented there.

Script changes have a separate requirement: they are tested against the real service before a pull request is opened. Kwame checks `SKILL.md` for the operation, edits the reference file, and runs his script against the live service first.